Removing text from the screen is a job for the app whenever a streamed Claude response gets stopped midway. Events that the client has received remain as they were, and the Claude API cannot withdraw them. The stop comes from safety classifiers that watch a response during streaming and halt it over a possible policy violation. The outcome is called a streaming refusal, and the app handles it by discarding the displayed fragment and showing the user a message instead.